**NetSuite and Infor M3 side by side in Claude for Manufacturing**

A plant using the Claude for Manufacturing plugin runs one of two ERP connectors, Oracle NetSuite or Infor M3. NetSuite came first and serves as the worked example in the skills, while `shared/erp-connectors.md` records where M3 differs.

| Topic | NetSuite | Infor M3 |
|---|---|---|
| Quantity signs | Sales order and fulfilment lines are negative | Order, delivery and receipt quantities are positive |
| Scope | Subsidiary and location | Facility and warehouse |
| Write guard | `approval-gates.md` | The same guard |

**Signs.** Within M3 there is one exception to positive quantities: the material plan signs demand negative. The skills are told to note the M3 sign rule for each record type under *Integrity checks* in `join-keys.md`.

**Writes.** Here the two systems are treated alike. For M3 the guard means that a skill makes only the calls in the connector file's record-by-record table, and approval does not extend that list.

**Operation times.** Where the NetSuite column of that table points to closed work orders for operation standards and actuals, M3 supplies them through `PMS100MI_LstOperations`. The file warns that the M3 field `RunTimeHours` is not hours and must never be used. The fields to use are `SetupTime`, `RunTime`, `UsedLaborSetupTime` and `UsedLaborRunTime`, read in the time unit that the plant profile's `### ERP scope` records for M3.

**Provenance.** A row from M3 is identified by `source_system` set to `infor_m3`. Its reference has the shape `infor_m3:<record>/<id>`, as in `infor_m3:delivery/4111327` or `infor_m3:mo/4001015937`.